**The version in the `opentelemetry-0_33` feature name**

`opentelemetry-0_33`, the OpenTelemetry Cargo feature of the Anthropic Rust SDK, carries a version in its name: `0_33` stands for 0.33. The OpenTelemetry crates that you install have to be at that same version. With this feature enabled, the install command therefore specifies `@0.33` on each crate:

```bash
cargo add anthropic --features opentelemetry-0_33
cargo add opentelemetry@0.33 opentelemetry_sdk@0.33 opentelemetry-stdout@0.33
```